Twenty to fifty imputations, generated with MICE or a similar technique and pooled by Rubin's rules, make up the multiple imputation option for missing trial data. For a continuous endpoint measured at several timepoints there is an alternative that imputes nothing and uses all the data: the Mixed Model for Repeated Measures, or MMRM. Both methods assume data are missing at random (MAR). These descriptions appear in the missing-data guidance of the clinical-trial-protocol skill in Anthropic's anthropics/life-sciences repository.